**Q: Want five reviewers running in parallel in Claude Managed Agents. Five roster entries?**

One entry is enough. The roster, the list of agents that a coordinator can delegate to, holds up to 20 unique agents, and the coordinator may spawn multiple copies of each one. List the reviewer once, and the coordinator can start five copies of it, each in its own thread with a separate context window. The number 20 limits how many distinct agents you list.

A separate limit applies to threads: a session has at most 25 child threads, idle ones included, so a long session may need to archive finished threads. Multiagent sessions are beta, under the `managed-agents-2026-04-01` header.